Working out a date such as 100 days from today means adding a duration to a date and time, a task that the Claude Academy course "Claude with Amazon Bedrock" says Claude isn't perfect at. Its reminder project therefore hands the calculation to Python code that Claude can call as a tool. That function copes with several time units, among them "seconds", "days" and "months". Its name is `add_duration_to_datetime`, and Claude is offered it through the JSON schema `add_duration_to_datetime_schema`.